**Runs and graders inside a case of a `claude plugin eval` report**

Inside each case of the HTML report that `claude plugin eval` writes for a Claude Code plugin, the with-plugin runs are listed first and the no-plugin baseline runs follow. Every run lists its graders, the pass/fail checks on what Claude produced, each with a pass or fail chip. Failed graders come already expanded with their explanation. An `llm` grader, scored by a judge model, also shows the judge's votes and the evidence it was given. This is where you learn why a run scored low.